A bike shop's developer, Piet, has a TypeScript function that looks up spare parts. So far he has pasted its output into prompts by hand, and he would like his agent to call the function itself.

In the TypeScript Agent SDK, `tool()` turns such logic into a type-safe MCP (Model Context Protocol) tool definition for use with SDK MCP servers. It takes four required arguments and one optional one:

```typescript
function tool<Schema extends AnyZodRawShape>(
  name: string,
  description: string,
  inputSchema: Schema,
  handler: (args: InferShape<Schema>, extra: unknown) => Promise<CallToolResult>,
  extras?: { annotations?: ToolAnnotations; searchHint?: string; alwaysLoad?: boolean }
): SdkMcpToolDefinition<Schema>;
```

Piet supplies a name, a description of what the tool does, a schema for its inputs, and a handler that wraps his lookup function. The call returns an `SdkMcpToolDefinition<Schema>`, which he places in the `tools` array of `createSdkMcpServer()`.